**Q: In Claude Platform, does my own AWS KMS key belong to the organization or to a workspace? I keep mixing these up.**

Both levels are involved, in that order. With customer-managed encryption keys (CMEK), you first add the key at the organization level, where it joins the **Encryption keys** list in the Claude Console. Then you choose a workspace from the dropdown menu at the top of the Data retention page and attach the key to it.

Treat the second stage with care, because the attachment is permanent. The workspace's key can't be removed or replaced, and if the key is deleted, Anthropic can't recover the data it protects. A new workspace is the ideal target, since existing data stays under Anthropic's key.